**Q: PreToolUse hook in Claude Code. Where's the shell command in the input?**

For the Bash tool it is in `tool_input.command`. A `PreToolUse` hook runs before a tool call executes, and Claude Code passes it JSON on stdin. `hook_event_name` names the event that triggered the hook, `tool_name` is the tool Claude is about to use, and `tool_input` contains the arguments Claude passed to that tool. When Claude runs `npm test`, the hook receives this:

```json
{
  "session_id": "abc123",
  "cwd": "/Users/sarah/myproject",
  "hook_event_name": "PreToolUse",
  "tool_name": "Bash",
  "tool_input": {
    "command": "npm test"
  }
}
```

Your script can act on any of these fields. For instance, `jq -r .tool_input.command` prints just the command.